**Code review: a tool description that changes on every request**

The harness under review is written in Python and runs long conversations on Claude Fable 5.1 through the Claude API, replaying `thinking` blocks each turn. It builds one tool like this:

```python
def build_tool(open_count, schema):
    return {
        "name": "search_tickets",
        "description": f"Search tickets. {open_count} are open.",
        "input_schema": schema,
    }
```

**Blocking: the description is re-rendered.** Preserved thinking includes a prefix check, which confirms that what came before a thinking block is unchanged. For tools it compares the complete definition: name, description and `input_schema`. Whenever `open_count` changes, this tool's description changes, and all thinking minted earlier becomes invalid. In the reports this shows up as `prefix_binding_mismatch` with `pattern=tool_schema_changed`. The word "schema" may mislead, because the schema here is constant; the API uses that one word for description edits too. Freeze the text for the conversation's lifetime:

```python
def build_tool(schema):
    return {
        "name": "search_tickets",
        "description": "Search tickets.",
        "input_schema": schema,
    }
```

The `schema` argument has to stay identical across requests as well.

**Blocking: dropping the tool when there are no open tickets.** The author proposed leaving the tool out on such turns. Removing a plain tool, or adding one back, has the same invalidating effect and is reported as `tool_set_changed`. Withdraw and add tools by reference instead.

**Not an issue: ordering.** The author asked whether the tool list needs a stable sort. The prefix check tolerates reordered tools, so it does not require one.